**Platform-dependent exemptions: fast mode and thinking binding betas**

`fast-mode-2026-02-01` and `thinking-binding-controls-2026-08-01` escape the rule that a fallback credit retry (beta) must send the same betas as the refused Claude request, but only in some places.

| Beta | Treatment |
| --- | --- |
| `fast-mode-2026-02-01` | Exempt on the Claude API. Must be left off the retry on Claude Models on Google Cloud (Google managed). |
| `thinking-binding-controls-2026-08-01` | Exempt, except on Claude Models on Google Cloud (Google managed) and Amazon Bedrock. |

A third beta, `context-1m-2025-08-07`, has no effect on models whose context window is 1M tokens, so omit it from both requests.